**Matching the workload to a Claude Code speed**

A CI/CD pipeline, a batch job, a long-running autonomous task, or any workload that has to stay cheap should run in Claude Code's standard mode. The picture changes when a developer is in a live debugging session, cycling quickly through code edits, or facing a time-sensitive deadline. In those situations response latency outweighs cost, and the setting to turn on with `/fast` is fast mode, accepting its higher per-token pricing.